Before giving up 90 minutes, Rafael, a backend engineer, wants to know what he will actually have at the end and whether any of it carries over to his own project.

Anthropic lists what attendees of "Claude Code, Level 1: From Ticket to Pull Request" leave with. They will have taken a ticket from first read to a reviewed pull request with Claude Code. They will have a CLAUDE.md and a skill that they wrote themselves. They will have built a review subagent and a hook that blocks a bad push. For Rafael's second question, Anthropic says attendees also leave with the first thing to run on their own repo right after the session, plus a clear path to Level 2. The workshop is free, virtual and offered on multiple dates.